Blocking an MCP server's tools by default in Claude Desktop on 3P takes `"*": "blocked"` followed by `allow` on the exact names of permitted tools, all inside the `toolPolicy` of a `managedMcpServers` entry. In third-party mode, on servers the app connects to, an exact name wins over wildcard names such as `read_*`, but not over a `blocked` name like `delete_*`. In other cases, the strictest value is used. Below, with a placeholder tool name, `delete_draft` stays blocked:

```json
"toolPolicy": { "delete_*": "blocked", "delete_draft": "allow" }
```